**`thinking={"type": "adaptive", "display": "updates"}`**

This `thinking` value asks the Claude API to return progress updates with readable text. It is a beta setting, so the request also carries the beta header `thinking-display-updates-2026-08-18`. Once both are in place, any `thinking` block in the response that has text in it is a progress update. A Python SDK request looks like this:

```python
client = anthropic.Anthropic()
response = client.beta.messages.create(
    model="claude-opus-5-6",
    max_tokens=16000,
    betas=["thinking-display-updates-2026-08-18"],
    messages=[{"role": "user", "content": "Find out why app.py fails at startup."}],
    thinking={"type": "adaptive", "display": "updates"},
)
```